A directory of arts grants has thousands of listings whose deadlines need checking against funders' websites each month. The maintainer runs them one at a time in a loop of regular Messages API calls, having assumed that bulk jobs can't look anything up online.

They can. The web search tool is allowed in requests sent through Claude's Message Batches API, so the monthly check can be submitted as a batch with a `web_search` tool in each request's `tools`. The searches themselves carry the same price as in regular Messages API requests, which on the Claude API is $10 USD per 1,000 searches.

Timing needs some slack. The Batches API throttles web search requests for each organization in order to protect shared capacity, and a large batch with many searches might take longer to complete. Submitting well ahead of the publishing date leaves room for that.